**New here. Before retrying a refused request, I tried passing my fallback credit token to token counting and it was rejected. Also, how do I cancel tokens I won't use?**

Both come from the way the tokens are designed. In the Claude API's fallback credit beta, `fallback_credit_token` belongs on the retry that you send to another model after a refusal. Token counting rejects the field, so strip it from any counting request.

You can't cancel a token, since no endpoint revokes one, and no endpoint reads one either. Outside message threads, a token is stateless, meaning the API stores nothing about it. An unused token stops working when its lifetime ends, 5 minutes after the refusal.